**Minimal Python snippet to take a Claude Tag Bundle off a channel?**

With the Anthropic Python SDK, delete the Bundle target, which is the record of one attachment. Its ID goes first, and the Bundle's ID goes in `bundle_id`:

```python
client = anthropic.Anthropic()

deleted_target = client.beta.organization.claude_tag.bundles.targets.delete(
    "btgt_011CZkZpBv9yQd6wKhAr8MnU1CZkZwPd5fSj8tMxUr3ZcH",
    bundle_id="capp_011CZkZjLP1cWxj5EtMmdgbq",
)

print(deleted_target.bundle_target_id)
```

You get back an object of type `bundle_target_deleted`, which confirms the removal of that one target and nothing more. Other attachments of the same Bundle, such as one on the channel's workspace, stay in place and still give Claude the access. The Enterprise Admin API key in `ANTHROPIC_API_KEY` needs the `write:claude_tag` scope. The Claude Tag API is in beta and is open to Claude Enterprise organizations only.